Renaming a field in a fitness tracking app means editing two GitHub projects, the web client and the server. The developer has been running one agent job per project and carrying notes between them by hand.

One session in Claude Managed Agents (beta) can mount several repositories. The `resources` list, which describes what is attached to a session, accepts multiple `github_repository` entries. Each has its own `url`, `mount_path` and `authorization_token`. In the Ruby SDK:

```ruby
resources = [
  {
    type: "github_repository",
    url: "https://github.com/org/frontend",
    mount_path: "/workspace/frontend",
    authorization_token: "ghp_your_github_token"
  },
  {
    type: "github_repository",
    url: "https://github.com/org/backend",
    mount_path: "/workspace/backend",
    authorization_token: "ghp_your_github_token"
  }
]

session = client.beta.sessions.create(
  agent: agent.id,
  environment_id: environment.id,
  async_tools: {type: "enabled"},
  resources: resources
)
```

The client code is mounted at `/workspace/frontend` and the server code at `/workspace/backend`, so both sides of the rename are in the same session.